**What's the success condition for `str_replace` in the Claude API text editor tool? Python sketch welcome.**

Exactly one match. The command arrives with `path`, `old_str` (the text to find) and `new_str` (its replacement). Zero matches is an error, and so is more than one. In either case, leave the file alone and return a `tool_result` with the error text and `"is_error": true`, which lets Claude recover.

```python
def str_replace(target, old_str, new_str, tool_use_id):
    text = target.read_text()
    count = text.count(old_str)
    if count != 1:
        return {"type": "tool_result", "tool_use_id": tool_use_id,
                "content": f"Expected 1 match, found {count}", "is_error": True}
    target.write_text(text.replace(old_str, new_str))
    return {"type": "tool_result", "tool_use_id": tool_use_id,
            "content": "Replaced 1 occurrence"}
```

Here `target` is a `pathlib.Path` that was already resolved and verified as inside the project root, never the raw `path`.